Detailed, compact and minimal are the three output formats that can be configured for gene set enrichment results in one Model Context Protocol (MCP) server on the Claude marketplace. Export of those results to TSV files is another feature on its listing. Both features belong to the plugin named Enrichr MCP Server, which uses the Enrichr API.